Switch-triggered harness bugs under preserved thinking on the Claude API come in three kinds. In the first, the harness strips thinking blocks on the switch or rebuilds the history from what each model saw. In the second, a re-rendered `system` prompt or tool list persists past the switch. In the third, the request has a shape that the target model does not accept, such as a `thinking` configuration it rejects or mid-conversation `role: "system"` messages it doesn't support.